An hour into a Claude Code session on a brand-new repository, Rafael decides the team should share some permission rules. The repository has no configuration folder yet, and he fears that anything he creates now will be ignored until he restarts.

He can go ahead. Claude Code loads a settings file created mid-session if the file's folder existed when the session started. The project's `.claude/` folder gets wider treatment: Claude Code loads the file even when that folder is created in the same session. Rafael can therefore make the `.claude/` folder, add `.claude/settings.json`, and have the running session load it.

He then runs `/status` and reads the `Setting sources` line, which lists the sources in use and skips empty files. Some settings in the shared file wait until he trusts the folder, and keys read only at session start, such as `model`, don't reach the running session.